**Where a mid-task request belongs in a Claude Sonnet 5.5 conversation**

A user sends "sort the results by date" while three tool calls are finishing. The application should build one user message holding the three results and then a text block with the user's words, so the request counts as a user turn. Pasting the words into a tool's output is the placement to avoid entirely. Claude Sonnet 5.5 mistakes user text for prompt injection most often when it appears inside a `tool_result` block.